A private channel on the MCP Contributor Discord is a temporary incident room. The Model Context Protocol (MCP) project does not treat it as a place for routine development, and channels on the server are public by default. One category is allowed to stay out of view: matters concerning an individual contributor may remain private.